An estimator pricing a new job spots a list of operations filed under a part number that nearly matches the one on his request, though the number is not in the item master. It is tempting to borrow it. The data-consolidate skill in Anthropic's Claude for Manufacturing plugin rules that out. A routing (an operation list) whose part number no normalization rung matches to the item master is reported under Class 1, the orphan record class, by the name "routing with no matching part." Normalization rungs are the steps that test whether a cleaned-up key finds a partner. The part was either renamed, retired, or never set up in the item master. The skill reports the routing with its operations and offers no automatic fix, and the routing is never used to quote a part it merely looks like.